Budgeting for a large extraction job on the Claude API should not assume that only valid results cost money. Rarely, a response won't fit the schema sent in `output_config.format`, and the request might be billed all the same. A stop reason can reveal the mismatch on models later than Claude 5.5, which helps the application discard that response. This possible charge for an unmatched schema is one of the billing considerations for structured outputs.